**Did the Claude turn end, or did it stop without a token?**

A missing `available` token does not by itself mean that the turn is over. The turn has ended when the response stopped for a reason like `end_turn`. A stop for `pause_turn`, `server_timeout` or `max_tokens` differs: `stop_details.resumption` then holds another type, `unavailable` for instance. A stop for `model_context_window_exceeded` also falls under handling for tokenless responses. In the Claude API's Resumable Messages beta, the field that separates these cases is `stop_reason`.